Adding credits to a Claude API account and managing how that account pays happen in one place. A developer who needs to do either task opens the Claude Console and goes to `platform.claude.com/spending/billing`, which is the Billing page. Because new Claude API accounts include no free credits, buying credits on this page is one of the ways to get started with the API.